**Playwright normally means three browser engines. Can I point my agent's script at Firefox in a Managed Agents cloud sandbox?**

Firefox is not installed there, and neither is WebKit. In a Claude Managed Agents (beta) `cloud` sandbox, the browser that Playwright uses is Chromium, so write the automation for it.

Chromium lives at this location:

```
/opt/pw-browsers/chromium
```

It is not on `PATH`, which means a shell lookup by command name won't reveal it. The pre-installed Playwright packages for Python and Node.js still locate it without configuration, because the sandbox sets `PLAYWRIGHT_BROWSERS_PATH` to `/opt/pw-browsers`. The browser lineup described here is for `cloud` environments only, as a self-hosted sandbox contains whatever your worker provides.